A platform administrator hesitates over a workflow that has write access to her repository and downloads strangers' repositories every night. Her question is whether anything in those downloads gets run.

The workflow uses `bump-plugin-shas` from `anthropics/claude-plugins-community`, which needs `permissions: {contents: write, pull-requests: write}` so that it can push updated plugin pins and open a pull request. For each stale external entry, up to `max-bumps` (default `20`), it clones the plugin at the new SHA.

The action's README states that only `claude plugin validate` runs against the cloned content, with no code execution: code from the cloned repository is not run. That command is the same check that step 30 of the companion `validate-plugins` action would run. Entries that pass are updated in `marketplace.json`, while entries that fail are skipped and listed in the run summary.